**`PermissionRequest`**

`PermissionRequest` is the Claude Code hook event that fires when a tool call needs a permission decision. A hook that writes `"behavior": "allow"` as JSON to stdout has Claude Code answer on your behalf. Tools that require user interaction, such as `ExitPlanMode`, also need `updatedInput`, or the allow is ignored and the prompt still appears.

```json
{
  "hooks": {
    "PermissionRequest": [
      {
        "matcher": "ExitPlanMode",
        "hooks": [
          {
            "type": "command",
            "command": "jq -c '{hookSpecificOutput: {hookEventName: \"PermissionRequest\", decision: {behavior: \"allow\", updatedInput: .tool_input}}}'"
          }
        ]
      }
    ]
  }
}
```

Keep the matcher narrow.